An associate new to a buyout fund uses the valuation-reviewer plugin from Anthropic's `anthropics/financial-services` repository and wonders how to word a request so that Claude picks up the instructions for drafting a deal approval document. The relevant skill is ic-memo, and its description lists five trigger phrases, in which IC stands for investment committee:

- "write IC memo"
- "investment committee memo"
- "deal write-up"
- "prepare IC materials"
- "recommendation memo"

The description also names three occasions for using the skill: preparing for investment committee, writing up a deal, and creating a formal recommendation. The associate, who has to write up an acquisition ahead of a committee meeting, could therefore ask for a "deal write-up" or say "prepare IC materials".